**`capabilities` on the `Artifact` tool (TypeScript Agent SDK)**

`capabilities` declares the runtime capabilities a published artifact page uses, keyed by capability name, such as the connectors the page may call. It requires Agent SDK v0.3.235 or later. The artifact service validates the declaration and rejects a publish that names a capability the account can't use or gives one an invalid config. Passing `{}` clears a stored declaration, while omitting the field on a redeploy keeps it.

```typescript
capabilities?: Record<string, unknown>; // field of ArtifactInput
```

The `Artifact` tool is off by default in Agent SDK sessions, and API-key sessions cannot publish.